`references/remote-http-scaffold.md` and `references/deploy-cloudflare-workers.md` are the two scaffolding reference files shipped with the `build-mcp-server` skill in Anthropic's `mcp-server-dev` plugin. The first holds a minimal remote Model Context Protocol (MCP) server in the TypeScript SDK and in FastMCP, the Python framework. The second holds a Workers-native scaffold for Cloudflare Workers, which the skill describes as the fastest deploy path. Either one is used to scaffold a remote HTTP server that has no UI.